**Q: My clinic's profile came out marked LIMITED DATA. What happens now?**

LIMITED DATA is a note that the cold-start-interview skill in Anthropic's claude-for-legal legal-clinic plugin adds to the practice profile when fewer than 10 materials were shared during the interview. If it's set, the skill has Claude tell you that downstream skills will be generic until more materials are added. Claude is also supposed to name two specifics. One is the biggest gap, such as a missing handbook, which means `/ramp` covers commands only. The other is the biggest easy win, such as uploading two or three motions you filed recently so that `/draft` gets sharper on your formatting conventions.